**`mcp_message`**

`mcp_message`, from `anthropic.lib.tools.mcp` in the Anthropic Python SDK, converts one message of a Model Context Protocol (MCP) prompt into a message for the Claude API. Apply it to each item in `prompt.messages`. Below, `client` is an `AsyncAnthropic` client and `mcp_client` is an initialized MCP `ClientSession`. The helper needs `pip install anthropic[mcp]` and Python 3.10+.

```python
from anthropic.lib.tools.mcp import mcp_message

prompt = await mcp_client.get_prompt(name="my-prompt")
response = await client.beta.messages.create(
    model="claude-sonnet-5-6",
    max_tokens=1024,
    messages=[mcp_message(m) for m in prompt.messages],
)
```